**Default thinking behavior**

The default for thinking, Claude's reasoning before an answer, has two parts on Claude Platform. Claude thinks when a request calls for it, and the response leaves out the text of that thinking. A Messages API call to Claude Opus 5.6 with `thinking` set to `{"type": "adaptive"}` shows the second part: its thinking block has no text. Keep the default when an application displays only answers and both their quality and their cost meet its needs.